**No remote control and no Auto-review in Claude Science**

A member who wants to connect a server or cluster to Claude Science with remote control, or to use Auto-review, should check how the organization handles its encryption keys. Neither feature works where the organization uses customer-managed encryption keys (CMEK). SSH is the other route to a server or cluster, and an Owner in a CMEK organization can allow it, except when the key covers only some workspaces.